**Search and workspace tools in the Smartsheet connector**

The Smartsheet connector for Claude, listed in the Claude marketplace, includes a `search` tool and four tools that deal with Smartsheet workspaces and folders. For navigation it offers `list_workspaces`, `browse_workspace` and `browse_folder`, and for making a new workspace it offers `create_workspace`. A tool here is a named operation that the connector makes available to Claude for working with a user's Smartsheet data.